Heavy use of prompt caching shrinks a Claude bill but does not avoid the 10 percent added for US-only inference. On Claude Sonnet 5.6, a 5-minute cache write goes from $2.50 to $2.75 per million tokens and a cache read from $0.10 to $0.11, just as input and output tokens rise. Long prompts on Claude Haiku 5.5, those over 100,000 tokens, get the increase on their already higher prices. The cause is the 1.1x data residency multiplier, which covers Claude 4.6 and later models.